**curl example to stop Claude Code reading `.env` for one group?**

I'd like a working command that denies reads of `.env` for a single RBAC Group.

**Answer:** Put a deny rule under `permissions` in the group's managed settings:

```bash
curl https://api.anthropic.com/v1/organizations/claude_code/managed_settings/rbac_groups/$RBAC_GROUP_ID \
    -H 'Content-Type: application/json' \
    -H 'anthropic-version: 2026-10-21' \
    -H 'anthropic-beta: ce-claude-code-managed-settings-2026-10-06' \
    -H "Authorization: Bearer $ANTHROPIC_API_KEY" \
    -d '{"settings": {"permissions": {"deny": ["Read(./.env)"]}}}'
```

`$ANTHROPIC_API_KEY` must be an organization-level Admin API key with the `write:claude_code_managed_settings` scope. Note that `settings` replaces the group's whole stored document, so add any other settings the group should keep. The Claude Code Managed Settings API is a beta for Claude Enterprise organizations only.